**Prompt says to fill `specs`, Claude returns `{}`**

*My prompt clearly asks for weight and color under `specs`, declared as just `"type": "object"`. Do I need stronger wording?*

Wording can't help, because the schema decides which keys exist. With Claude structured outputs, `additionalProperties` must be `false`, so Claude returns only keys that you list. The API accepts an object whose `properties` is empty or missing, but `{}` is then the only possible value. Name each key in `properties`:

```json
{
  "type": "object",
  "properties": {
    "weight": { "type": "string" },
    "color": { "type": "string" }
  },
  "required": ["weight", "color"],
  "additionalProperties": false
}
```

If you pass a class or schema to an SDK instead, make each key a field there.